**Postmortem: a truncated response broke our advisor tool agent**

*System.* Our Python agent uses the beta advisor tool of the Claude Messages API, which lets the executor model consult a stronger advisor model mid-generation. Its setup matches Anthropic's example loop:

```python
tools = [
    {
        "type": "advisor_20260301",
        "name": "advisor",
        "model": "claude-opus-5-6",
    },
    # ... our own tools
]

response = client.beta.messages.create(
    model="claude-haiku-5-5",
    max_tokens=4096,
    betas=["advisor-tool-2026-03-01"],
    tools=tools,
    messages=messages,
)
```

The executor is `claude-haiku-5-5`, the advisor is `claude-opus-5-6`, and the beta header accompanies each call.

*What happened.* A refactor replaced the stop-reason checks with "re-send unless `end_turn`". A long answer then hit the 4096-token limit and came back with `stop_reason` `max_tokens`. The loop had appended that partial assistant turn and sent it again as the final message. A trailing truncated assistant turn counts as a prefill, which Claude 4.6 and later models reject, so the request failed.

*Root cause.* Re-sending is correct for `pause_turn`, where a server tool is pending and the API completes it on the next request. The refactor extended that handling to a stop reason for which it is wrong.

*Fix.* We restored the two cases that keep the loop alive, inside `for turn in range(1, MAX_TURNS + 1)` with `MAX_TURNS = 10`:

```python
messages.append({"role": "assistant", "content": response.content})
if response.stop_reason == "pause_turn":
    continue
if response.stop_reason != "tool_use":
    break
```

Only `tool_use` goes on to run our client tools. Every other reason, `end_turn` and `max_tokens` included, leaves the loop.

*Recovery rule.* After a `max_tokens` exit, we delete the cut-off assistant turn from `messages` and retry with a larger `max_tokens`. A second route exists when the turn has no `tool_use` block: keep it and append a new user message so that the model continues the response.